Keeping users of a managed device from signing in to claude.ai in Claude Desktop takes two things in one managed source, such as an MDM profile. The first is a connection, for example an inference provider or bootstrap keys; without it, standard Claude Desktop opens. The second is `deploymentMode` set to `3p`, available from Claude Desktop 4.16336.0. With both in place, the app runs on the managed connection and **Or sign in with Claude.ai** is absent from the sign-in screen.